**Decision Guide: Setting the Optional Arguments of Voyage's `embed()`**

Voyage AI's Python method for turning text into embedding vectors has one required argument and three with defaults. The embeddings guide in Anthropic's Claude Cookbooks repository specifies it this way:

```
voyageai.Client.embed(texts : List[str], model : str = "voyage-2", input_type : Optional[str] = None, truncation : Optional[bool] = None)
```

**Which model?** The guide recommends two: `voyage-2`, which is used when `model` is omitted, and `voyage-code-2`.

**Are the texts for retrieval or search?** If so, the guide recommends setting `input_type` when you encode queries or documents, because doing so enhances retrieval quality. Use `query` for queries and `document` for documents. With either value, Voyage prepends a special prompt to your text and sends the extended input to the embedding model. Left at `None`, the default, the text is encoded directly. The guide adds that embeddings generated with the argument and embeddings generated without it are compatible.

**What should happen to text longer than the context length?** The `truncation` argument offers three behaviors:

- Choose `True` if you want over-length texts cut down to fit the context length before the model vectorizes them.
- Choose `False` if you want an error whenever any given text exceeds the context length.
- Leave it at `None` for the middle course. Voyage truncates a text that slightly exceeds the context window and raises an error for one that significantly exceeds it.

A call that embeds documents and rejects over-length input combines these choices:

```python
result = vo.embed(texts, model="voyage-2", input_type="document", truncation=False)
```

Here `vo` is a client made with `voyageai.Client()` and `texts` is a list of strings.